**Q: I always thought "effort" on the Claude API only meant longer or shorter reasoning. Does it touch anything else?**

It covers more than reasoning. The effort parameter governs three things: how much the model thinks, how much tool calling it does, and how much it verifies its own work. Turning it down usually lowers the cost per task and often makes the task finish sooner. No fixed accuracy penalty comes with that, since the loss depends on both the model and the task. If you leave the parameter alone, you get a default that differs by model on the Messages API: Claude Opus 5.5 defaults to `medium`, for example, while Claude Sonnet 5.5 defaults to `high`.